`"never"` is the default value of `clear_at` on a mid-conversation system message, which is a `role: "system"` entry inside the `messages` array of the Claude Messages API. With this value, the model receives the message's text at its position on every request that includes it. Leaving the field out has the same effect, so the message below behaves as `clear_at: "never"`. The alternative, `"next_user_message"`, limits the text to one turn and is a beta that needs the `mid-conversation-system-clear-at-2026-08-21` header.

```json
{ "role": "system", "content": "From now on, every suggestion must include explicit type annotations." }
```